Swift LSP is a plugin in the Claude marketplace that supplies Claude with real-time code intelligence for the Swift language. It works through SourceKit-LSP. According to its marketplace listing, the plugin offers four capabilities: instant diagnostics, go-to-definition, find references and type info. The listing sums up the plugin as "Real-time Swift code intelligence for Claude".